**Q: I thought restoring a backup in self-hosted Claude Managed Agents was strictly part of rolling back an upgrade. We haven't upgraded. Is a restore still an option?**

A: Yes. A restore replaces the deployment's database with a backup and starts the release that the backup came from. The case that requires it is a rollback where the old release refuses the migrated database, but you can also restore without changing releases. In that situation, wherever the steps mention the "old" release or the "new" release, both mean the release you already run.

Either way, the cost is the same: a restore discards everything that clients have written since the backup started.